SlidesGPT, a plugin in the Claude marketplace that generates presentations with AI, offers more than one output format. According to its listing, users can export and download presentations as PowerPoint, Google Slides, PDF and more. Those three formats are the ones the listing names, and the words "and more" follow them without further detail.